The community manager of a coworking space wants to halt a desk-assignment agent right away, but her last typed instruction bounced with a 400. The developer finds that the workspace no longer permits the geography where this session runs inference, and wonders whether the agent is now out of reach.

It can still be interrupted. For a Claude Managed Agents session with async tools (beta, header `managed-agents-2026-04-01`), a disallowed inference geography has these effects:

- A `user.message` event is rejected with status 400.
- An answer to one of the agent's calls might get the same error.
- Interrupting the agent continues to work.

So the stop button can stay enabled in the app while the chat box fails. The remedy for the 400 is to allow the session's geography in the workspace again.